Rebuilding a leaf is part of checking any event against the Access Transparency transparency log (beta): a verifier reconstructs the log entry from the event it was served and accepts the event when the inclusion proof matches. The entry's first byte, the leaf version, says which set of fields the leaf commits to. For the JSON itself, the log uses a standard canonical form so that the rebuilt bytes can match. That standard is RFC 8785, known as the JSON Canonicalization Scheme.